Hiro is building an assistant for a furniture retailer out of several AI agents: one greets the customer, another handles orders, a third handles returns. He needs a way to describe which agent passes the conversation to which, and under what logic.

The agent-graphs skill in the LaunchDarkly plugin for Claude is meant for this case. It creates and manages agent graphs, which are directed graphs of configs connected by edges with handoff logic. In Hiro's design, each agent has a config, and an edge from the greeter's config to the returns config carries the logic for that handoff. The plugin's listing says to use the skill "when building multi-agent workflows where configs route to each other." After installing the plugin and signing in to LaunchDarkly, Hiro can describe the workflow to Claude or call the skill directly:

```
/launchdarkly:agent-graphs
```